**A setting that silently did nothing**

Ben ported a helper for Claude Code from its Markdown file into a launch script for his museum's website. Everything started without an error, yet the `color` value he copied over had no effect.

That is expected. His script passes JSON to the `--agents` flag, which defines subagents for the current session. In such a definition, `color` and `experimental` aren't accepted, and Claude Code ignores them instead of rejecting them.

Besides `prompt`, which holds the system prompt, an `--agents` definition accepts these frontmatter fields: `description`, `tools`, `disallowedTools`, `model`, `permissionMode`, `mcpServers`, `hooks`, `maxTurns`, `autoCompactWindow`, `skills`, `initialPrompt`, `memory`, `effort`, `background`, `omitClaudeMd` and `isolation`.

Ben compares his JSON against that list, keeps `tools`, `model` and `maxTurns`, and deletes `color`.